**Q: I'm just getting started with the ACME retail storefront in anthropics/commerce-agents, and I was browsing the catalog. The espresso machine has a nice photo. I assume that's a picture of the actual ACME Signature model, right?**

No. The ACME products in the retail example of anthropics/commerce-agents are fictional, and the images do not depict them. Each photo illustrates the category of the product it accompanies. `AR-1002.webp`, paired with the ACME Signature 15-Bar Espresso Machine with Steam Wand, stands in for that kind of product and is a CC0 1.0 image from flickr. The images were also curated so that no real brand, logo or identifiable person appears in any of them.